An ontology specialist is reviewing a colleague's converted instrument output and asks where the file says which vocabulary its terms come from.

In the Allotrope Simple Model (ASM), a JSON-based standard for laboratory instrument data, that information lives under the `$asm.manifest` key. The manifest is the part of an ASM document that links to ontologies and schemas. The schema overview in the instrument-data-to-allotrope skill, from Anthropic's bio-research plugin, shows the key holding two lists, `vocabulary` and `contexts`:

```json
"$asm.manifest": {
  "vocabulary": ["http://purl.allotrope.org/voc/afo/REC/2023/09/"],
  "contexts": ["http://purl.allotrope.org/json-ld/afo-context-REC-2023-09.jsonld"]
}
```

The `vocabulary` entry in this example points to `http://purl.allotrope.org/voc/afo/REC/2023/09/`, and the `contexts` entry points to a `.jsonld` file. The reviewer checks both lists at the top of the document.